quote-build, a skill in Anthropic's Claude for Manufacturing plugin, normally prices material at the price the plant actually paid on a named purchase order. If purchase-order history is not available, the skill takes the material price from a current supplier quote or from a figure someone supplies. Whichever of the two it uses, it gives the date of that price alongside the figure.